**Q: I've been setting up Claude workspaces and agents one at a time, and it's getting tedious. Is there a way to just describe what should exist?**

What you're describing is declarative management, and Anthropic supports it with an official Terraform provider named `anthropics/anthropic`. The provider manages Claude Platform resources as code, with workspaces and agents being two examples of what it handles. It is one of Anthropic's four kinds of official tooling, alongside the `ant` CLI, the client SDKs, and the framework libraries. Its purpose differs from that of the client SDKs, which are general-purpose Messages API clients. For defining Claude Platform resources declaratively, the Terraform provider is the tool to reach for.